Mei is a contractor who tracks her dotfiles closely. After signing in to Claude Code with a client's account, she spotted two new files in `~/.claude`. After she logged out at the end of the engagement, both were gone, and a friend on a different kind of account had never seen them at all.

The first file, `~/.claude/policy-limits.json`, is Claude Code's cache of the feature policy settings for an organization. It's present only for some account types, which accounts for her friend's experience, and it's refreshed automatically. The second, `policy-limits.json.stamp.json`, is a sidecar that records which account or API key the cache belongs to.

Claude Code deletes both files when you log out, so their disappearance was expected. The retention sweep, which removes session data older than `cleanupPeriodDays`, doesn't remove them.